# Claude Fable 5 in Claude Code

Claude Fable 5 was introduced in Claude Code 2.1.170 on June 9, 2026. Anthropic described it as a Mythos-class model that had been made safe for general use, and said its capabilities exceeded those of any model the company had ever made generally available. Access in Claude Code required updating to version 2.1.170.